The owner of a small HVAC shop is pricing a rooftop job on the expectation that her crew can climb the building's existing ladder. She knows the price depends on that, so she wonders whether the customer's copy needs to say it.

It does, according to the gotchas file of the proposal-builder skill in Anthropic's Small Business plugin. An assumption that the owner knows about but the customer never saw offers no protection, and it becomes the owner's problem once it proves wrong. Mentioning it to the owner while leaving it out of the document is the mistake the file warns against. The assumption belongs in the customer-visible text with its consequence named, as in the file's example:

```
This price assumes roof access by the existing ladder. If a crane or lift is
required, add USD 1,800.
```

Written this way, a would-be dispute becomes a pre-agreed change order.